**Q: I'm on the IT side and have been asked to review the Sandstone connector for Claude. How does it talk to Sandstone, how is access scoped, and where are the docs?**

The connector works through the Sandstone API, which uses GraphQL. Access is limited to the signed-in user's workspace and permissions, so Claude sees only what that person can already see in Sandstone. The technical documentation is at https://docs.sandstone.com/mcp. Sandstone gives these details in a note for IT teams on its Claude marketplace listing. For your review, the same listing also says that Claude cannot change who has access to the workspace, touch billing, or delete records in bulk.